**After a minor upgrade of `@anthropic-ai/sdk`, our TypeScript build reports a type error, though the code runs as before. Is that allowed?**

It can be. The Anthropic TypeScript SDK generally follows SemVer (semantic versioning), and backward compatibility is taken seriously, but three kinds of backward-incompatible change may be released in minor versions:

1. Changes that touch only static types and leave runtime behavior unbroken.
2. Changes to library internals that are technically public but are not intended or documented for external use.
3. Changes that aren't expected to affect the vast majority of users in practice.

A new compile-time error with unchanged runtime behavior fits the first kind. If your code relies on undocumented internals of the library, the second kind is also worth checking.